A veterinary clinic's intake assistant turns pet owners' descriptions into short notes through the Claude API. Its developer keeps a capacity spreadsheet with a single cell labeled "our limit" and cannot decide whether that cell should hold a cost or a call count.

The spreadsheet needs more than one cell. Claude API limits are organized into usage tiers, and every tier carries two kinds of limits:

- **Spend limits** set the maximum monthly cost of API usage.
- **Rate limits** set the maximum requests per minute (RPM) and tokens per minute (TPM).

She should therefore track monthly cost, RPM, and TPM separately. The clinic's values appear in the Claude Console, with rate limits at `https://platform.claude.com/spending/rate-limits` and spend limits at `https://platform.claude.com/spending/spend-limits`.